# Features that work inside a Message Batch

A Message Batch on Claude Platform can hold almost any Messages API request, although a small number of parameters return a validation error. Supported features include vision, system messages, multi-turn conversations, extended thinking, most beta features, and tool use with all server tools (web search, web fetch, code execution, MCP connectors, advisor, tool search). Resumable Messages, a beta feature for continuing a long response in a later request, also works. Independent processing of each request lets one batch mix request types.